**Choosing colors that are easy to read**

Marcus is colorblind and finds some terminal colors hard to tell apart during long coding sessions. In Claude Code, the `/theme` command changes the color theme, and its list includes colorblind-accessible themes, also called daltonized themes.

The picker covers other needs as well. An `auto` option matches the terminal's light or dark background, and there are light and dark variants to select directly. ANSI themes use the terminal's own color palette, which suits someone who has already tuned those colors. Custom themes from `~/.claude/themes/` or from plugins appear in the same list.

If nothing offered works for Marcus, he can select **New custom theme…** in the picker and create his own.